If part of a plugin works in Cowork tasks and Claude Code sessions but does nothing in an ordinary claude.ai chat, check whether that part is an agent or a hook. Files under `agents/*.md` and the definitions in `hooks/hooks.json` get skipped by chat unless the conversation has the unified Claude experience. Skipping doesn't block the install: the plugin is still accepted in chat, only without its agents and hooks.